**Q: I figured our first AI agent pilot should go straight at the trading systems, since that's where the money is. Isn't that the best way to prove value?**

Anthropic's financial services guide to building autonomous AI agents advises the opposite. For Phase 1 of its roadmap, which is proving value with a pilot, it says to avoid anything touching core trading systems initially. Its recommendation is to pick a problem that is painful but contained, and it names two that work well: equity research support and tier-1 customer inquiries. The word "initially" matters, because the warning applies to the starting point. The same guide does plan for trading and advisory agents, which it classes as high-risk.